**Comparing the handsontable and hyperformula skills**

The Claude marketplace plugin called Handsontable Skills covers a data grid and a calculation engine, and it gives each of them a separate Claude skill. The two skills differ in the product they serve, the language that product is described with, and the cues that call for them.

| | `handsontable` skill | `hyperformula` skill |
|---|---|---|
| Product | Handsontable DataGrid | HyperFormula, abbreviated HF |
| Kind of software | Data grid with spreadsheet-like UX | Headless, open-source spreadsheet calculation engine |
| Language named | JavaScript | TypeScript |
| When to use it | Whenever the user asks about Handsontable DataGrid | When the user works with HyperFormula |
| Example cues | Mentions of "handsontable", "HotTable" or "data grid" | Mentions of HyperFormula or HF |

The word "spreadsheet" appears in both descriptions but plays a different part in each. For Handsontable DataGrid it describes the user experience: the grid is a JavaScript component whose UX resembles a spreadsheet. For HyperFormula it describes the kind of calculation, since HyperFormula is a spreadsheet calculation engine and is characterized as headless.

Their cues also differ in breadth. One listed trigger for `handsontable`, the phrase "data grid", is a generic term and not a product name, so a mention of a data grid counts as a trigger even without the word Handsontable. The example cues given above for `hyperformula` are the engine's full name and its two-letter abbreviation. Neither set of examples is the complete list for its skill.